A freelance developer who watches her spending closely likes the idea of a usage gauge in Claude Code, but she worries that refreshing it after every turn will add to her bill. With Token Weather, a mod from the anthropics/claude-code-playground repository, it doesn't. The mod gets its `context` figures from `$.session.usage()`, and its README says the call is free: the mod doesn't ask for a breakdown, so no token-count request is sent. The mod also never calls a model itself.

The figures it reads are the ones the Claude Code status line already shows under the names `total_input_tokens`, `context_window_size` and `used_percentage`. Token Weather presents those same values as a one-line forecast in the band above the prompt.